# Questions and answers on REVIEW.md in anthropics/anthropic-cli

**What is the file for?**
It instructs reviewers of the `ant` CLI, the Claude Platform's command-line tool. Its lists say which issues to report as Important alongside functional bugs and which issues not to report.

**Can it be edited by hand?**
Only in part. Rules for the repository's hand-written code go under "This repository's own rules". A generator writes the rest, so changes elsewhere belong in the generator.

**Is a new runtime check acceptable if it gives a clearer error?**
No. Where the code could go on without it, a new runtime check of an API response (a model's tool input included), or a new runtime type check of input the caller's types cover, is Important. Idiom and robustness do not justify it either. The exemptions are a null check on an optional value, a value deciding a security or permission question, a tool runner parsing a model's tool input into the tool's declared type, and a read into a possibly non-object error body that would otherwise throw, whose fields still pass through as-is.

**Should a printed credential be flagged?**
Not when `ant auth print-credentials` prints it.

**Why is `os.Exit` tolerated in `getDefaultRequestOptions`?**
Its signature has no error to return, so exiting after a failed credential step goes unreported.

**What else is left alone?**
Reviewers skip a flag read on the command that declares it, such as `--workspace-id` on `ant auth login`, and `net/http` requests to the OAuth token endpoint through `config.NewTokenHTTPClient()`. They skip control characters in a returned error, which `cmd/ant/main.go` escapes on printing, and a `bump go sdk` line under Chores in `CHANGELOG.md`. A test using `t.Setenv` or the package-level `Command` may omit `t.Parallel()`.